# Spec for a helper that builds `fallbacks` entries in Python

Server-side fallback is a Claude API beta that reruns a classifier-refused request on other models. This helper checks a `fallbacks` list for the `server-side-fallback-2026-07-01` beta before it is sent.

```python
ALLOWED = {"model", "max_tokens", "thinking", "output_config", "speed"}

def build_fallbacks(entries):
    if not 1 <= len(entries) <= 3:
        raise ValueError("1 to 3 entries")
    for entry in entries:
        if set(entry) - ALLOWED:
            raise ValueError("unknown key")
    return [{k: v for k, v in e.items() if v is not None} for e in entries]
```

**What it catches.** The API returns a 400 error for a wrong entry count or a sixth kind of key. Each valid entry gets one attempt before the next runs.

**Why it strips `None`.** Under this beta, `null` on an entry discards the request's value and gives that attempt the model's default. The exception is `max_tokens`, where `null` means not set. A library that writes unset fields as `null` would wipe the settings on all entries, which is why the SDK omits them. Under `server-side-fallback-2026-06-01`, `null` always means not set. Callers who want a deliberate `null` add it after the helper runs.

**What the API still checks.** Every model must be a permitted fallback of the requested model, and distinct from it and from other entries after alias resolution. Before anything runs, the resolved request must be valid as a direct call to each named model. A forced tool must be accepted by all of them. Mid-conversation changes require `system` message support everywhere, which Claude Sonnet 5 lacks. Per-message effort is such a message and falls under that rule; Claude Opus 4.8 silently ignores it.